On Wednesday, a developer at a pet-sitting marketplace subscribed to Anthropic's bucket alerts. On Friday she looks up the bucket out of curiosity and sees it marked unhealthy, though her server logged no warning.

Organization webhooks (Claude API, beta header `webhooks-2026-10-07`) have two cases that look like this. If the customer-owned storage bucket failed before the storage events were added to the endpoint, `external_storage.failed` might be missed while `status.healthy` reads `false`. If buckets at several organizations, hers among them, start failing on the same day, she might miss `external_storage.failed`, `external_storage.recovered` and Anthropic's emails as well; `status.healthy` is then usually `false`.

In both cases the status field is the better evidence. She catches up by listing her buckets whenever she first adds event types to an endpoint, and then regularly. For this `false`, she tells the Anthropic account team at once.